**Worked Example: "What time is it?" with Claude on Amazon Bedrock**

This example traces one request through a Python application built with the helper functions from Claude Academy's Amazon Bedrock course. The application offers Claude one tool, `get_current_datetime`. The tool is needed because real-time information, like the exact current time, is not available to Claude on its own.

**Claude requests the tool.** The server sends the user's question, "What time is it?" The assistant message that comes back includes a `toolUse` part asking for `get_current_datetime`, and the server adds that message to its history, a list named `messages`.

**The server executes the tool.** The helper `run_tools()` receives the response parts and runs the requested function, which produces "2025-04-03 12:54:00".

**The server returns the result.** The output is wrapped in a tool result part and appended as a user message:

```python
add_user_message(messages, run_tools(parts))
```

Printing `messages` at this point shows three entries. The last is a user message whose tool result holds "2025-04-03 12:54:00" with the status "success". The server then sends the history back to Claude along with the tool's schema:

```python
text, parts = chat(messages, tools=[get_current_datetime_schema])
```

**Claude uses the result.** The reply in the course's run was "The current date and time is 2025-04-03, 12:54:00." Claude took the raw timestamp and phrased it as a natural sentence.

Those four headings are the whole tool use cycle on Amazon Bedrock: a request from Claude, execution on the developer's server, return of the results, and a final response that incorporates them.